**Why Claude Code may not register an MCP server as a channel**

If an MCP (Model Context Protocol) server that should push messages into a Claude Code session never gets registered as a channel, check which protocol revision it negotiates. On the v2 MCP runtime, unless compatibility mode is active (Claude Code v2.1.323 or later started with `MCP_SDK_GENERATION=v1`), revision 2026-07-28 leaves a channel server unable to deliver channel messages. Holding the server to the earlier handshake solves this, at the cost that no other server is asked about that revision either. The setting that does it is `MCP_PROTOCOL_NEGOTIATION` with the value `legacy`.